Someone who used to type `claude-science` on a Linux server was running the old Claude Science desktop app, even though the software sat on a server. That server version counts as part of the same product as the separate app that people ran on their own computers. Both forms fall under the name Claude Science desktop app, which is now closed.